**Q: Autocomplete shows nothing for stop strings on my `LanguageModelSession` backed by Claude. Wrong parameter name?**

You aren't missing a name. Stop sequences are a Messages API feature that Apple's Foundation Models provider protocol has no representation for, so a `LanguageModelSession` running Claude through the Claude for Foundation Models Swift package (beta) can't receive them. If the goal was output with a predictable shape, structured output is supported: mark a type `@Generable` and request it with `generating:`.

```swift
@Generable
struct Trip {
  @Guide(description: "Destination city") var destination: String
  @Guide(description: "Length in days") var days: Int
}

let response = try await session.respond(to: "Plan a trip to Tokyo.", generating: Trip.self)
```

A model without that capability makes the package throw `LanguageModelError.unsupportedGenerationGuide`.